**Four slips in Go Managed Agents code, each with its correction**

Developers new to the beta Managed Agents calls in the Anthropic Go SDK can get the shape of a parameter wrong in the following ways.

*Slip 1: the model as a string.* Writing `Model: "claude-opus-5-6"` in `anthropic.BetaAgentNewParams` skips a required wrapper struct. The correct form is:

```go
Model: anthropic.BetaManagedAgentsModelConfigParams{ID: "claude-opus-5-6"},
```

*Slip 2: wrapping everything, or nothing.* The fields differ. An agent's `Name`, a session's `EnvironmentID` and the agent `ID` given to a session are plain values. `System` and `Title` go through `anthropic.String(...)`, `Version` through `anthropic.Int(...)`, and `Enabled` through `anthropic.Bool(...)`.

```go
Name:   "Coding Assistant",
System: anthropic.String("You are a helpful coding assistant."),
```

*Slip 3: one entry for two web tools.* The `web_fetch` and `web_search` tools do not share a setting. Each has its own variant of `anthropic.BetaManagedAgentsAgentToolConfigParamsUnion` and its own params type, and each occupies a separate element of the toolset's `Configs` slice:

```go
Configs: []anthropic.BetaManagedAgentsAgentToolConfigParamsUnion{
    {OfWebFetch: &anthropic.BetaManagedAgentsWebFetchToolConfigParams{Enabled: anthropic.Bool(false)}},
    {OfWebSearch: &anthropic.BetaManagedAgentsWebSearchToolConfigParams{Enabled: anthropic.Bool(false)}},
},
```

*Slip 4: using the result before the error check.* Both `client.Beta.Agents.New` and `client.Beta.Sessions.New` accept `ctx` as their first argument and hand back two values, the created object and `err`. Test `err` first, and read `agent.ID` or `session.ID` only after that test passes:

```go
if err != nil {
    panic(err)
}
fmt.Println(agent.ID)
```